**Q: Does Anthropic's lesson-planning skill write the same social studies lesson for a first grader and a high school senior?**

No. The `k12-lesson-plan-creation` skill, in Anthropic's GitHub repository anthropics/k12-teacher-skills, has a social studies reference file (`references/social_studies.md`) that sets separate adjustments for four grade bands: K–2, 3–5, 6–8 and 9–12. Each band has its own guidance on five things: how background knowledge is delivered, what kinds of historical sources students work with, how they handle the analysis questions, what the exit ticket (the closing task in which students answer the lesson's supporting question) looks like, and how vocabulary is treated. The file tells Claude to apply these adjustments throughout the lesson.